After a fitness-coaching app switched its training-plan generator from plain requests to a hand-written stream reader, a debug panel went blank. The panel used to show the half-finished block of a paused reply, taken from `incomplete_content`.

This is expected with Resumable Messages, in beta on the Claude API. A stream doesn't fill `incomplete_content`. It signals the unfinished block on that block's stop event:

```sse
event: content_block_stop
data: {"type": "content_block_stop", "index": 1, "incomplete": true}
```

The team has two ways forward. A hand-written reader watches for `"incomplete": true`, keeps that block out of `content`, and can feed the panel from the deltas it collected. Alternatively, the app can use the SDK's streaming helpers, which move an incomplete block from `content` to `incomplete_content`, the place where the panel already looks.